**I assumed Finish setup reopens the whole EFS storage form so I can retest and rename my bucket. Is that right?**

It covers the retest but not the rename. For Enterprise Frontier Safeguards (EFS, beta) customer-owned storage, click **Test again** after a fix if the Claude Console dialog is still open. Once it's closed, go to **Storage destinations**, click **Finish setup**, and then click **Test setup**. Should the test keep failing, tell your Anthropic account team.

**Finish setup** holds on to the AWS account and bucket name that you entered originally. To use a new bucket name, begin again with **Connect storage**.